Voting is one of the parallelization approaches in Anthropic's "Building Effective AI Agents" guide, where multiple prompts assess the same material. The guide says voting patterns work well for two jobs. One is reviewing code for vulnerabilities with several different prompts. The other is evaluating whether content is appropriate, using multiple prompts with different vote thresholds so that false positives and false negatives are balanced.